Yesterday Callum got Claude Code talking to his company's AI proxy from a terminal. Today a fresh terminal has forgotten the settings, and the editor he opened from the dock never saw them at all.

This is how shell exports behave. The proxy is an LLM gateway between Claude Code and the model provider, and Callum configured it by exporting variables. Those exports apply only to that terminal session and to programs started from it, so an editor launched from the dock or Start menu doesn't receive them.

To have new terminals carry the values, he adds the same lines to his shell profile, such as `~/.zshrc` or `~/.bashrc`:

```bash
export ANTHROPIC_BASE_URL=https://llm-gateway.example.com
export ANTHROPIC_AUTH_TOKEN=sk-gateway-key
```

PowerShell users put their `$env:` lines in `$PROFILE`. Surfaces besides the CLI, such as VS Code, have their own gateway configuration steps.